On the train home, Marco, a lab technician, opens Claude on his phone to look again at a single-cell map from that morning. At his desk he could select cell types and search for genes. Now he sees a flat image he can't interact with.

Nothing is broken. Claude Science's interactive viewers, which let people explore scientific results beside a chat, work on a computer. A phone or tablet shows either a picture of the result or its text instead of the viewer.

To explore the map again, Marco opens the same chat on a computer and selects the result in Claude's answer. Switching to a tablet wouldn't help, because tablets get the same picture or text as phones.